Marcus runs operations for a five-person startup. A designer has moved to a different project, and he wants her off the old project's workspace today. It is a one-time job, so writing a program feels excessive, but he has a terminal open.

A single curl command against the Claude API's Delete Workspace Member endpoint handles it. Marcus sets three shell variables: `WORKSPACE_ID` for the workspace, `USER_ID` for the designer, and `ANTHROPIC_API_KEY` for his API key. Then he runs:

```bash
curl https://api.anthropic.com/v1/organizations/workspaces/$WORKSPACE_ID/members/$USER_ID \
    -X DELETE \
    -H 'anthropic-version: 2026-10-21' \
    -H "Authorization: Bearer $ANTHROPIC_API_KEY"
```

The `-X DELETE` flag sets the HTTP method, and the key travels as a Bearer token in the `Authorization` header. On success, the API returns HTTP 200 with `type` equal to `"workspace_member_deleted"` along with the two IDs.